**I learn best from something I can paste. What does a full Claude Opus 5.6 request with refusal fallbacks look like in Rust?**

With `client` already created by `Client::from_env()`, inside an async function, the request is:

```rust
use anthropic::types::beta::messages::{BetaFallbacksParam, BetaMessageParam, MessageCreateParams};

let params = MessageCreateParams::new("claude-opus-5-6", [BetaMessageParam::user("Hello")], 16000)
    .add_beta("server-side-fallback-2026-07-01")
    .fallbacks(BetaFallbacksParam::Default);
let message = client.beta().messages().create(params).await?;
```

Server-side refusal fallbacks are a beta feature of the Claude API, which explains three details. All three types come from the beta module, including the unprefixed `MessageCreateParams`. The header is added explicitly with `add_beta()`. The call goes through `client.beta().messages()`. The `16000` is `max_tokens`. If the reply holds a `fallback` block, remove the thinking and tool calls before that block from `message.content` before you call `tool_uses()` or `add_message()`, and keep the `fallback` block.